# Test plan: a request builder for the MCP connector

**Component under test.** The component assembles `mcp_servers` (remote Model Context Protocol server definitions) and `mcp_toolset` entries in `tools` for the Claude Messages API's MCP connector, which is in beta.

## Group A: pairing of servers and toolsets

| Case | Expected outcome |
| --- | --- |
| A toolset's `mcp_server_name` has no match in `mcp_servers` | Fails validation |
| A defined server has no toolset | Fails validation |
| Two toolsets reference one server | Fails validation, since exactly one is required |
| `configs` names a tool the server lacks | Accepted |

The last row differs because servers can change their tools, and the API therefore allows unknown keys in `configs`. The builder must not treat that case as an API error.

## Group B: server names

Run these cases against Claude Opus 5.6 and Claude Sonnet 5.6, the models on which the API checks server names. An empty name, an overlong name and a name with an unsupported character each return a 400 with error code `mcp_server_name_invalid`. Read the limits from the error message. Add one case in which the bad name sits in an `mcp_tool_use` block sent back to the API, because those names are checked too.

## Group C: merged settings

Use this fixture for the preview screen that shows each tool's effective values:

```json
{
  "type": "mcp_toolset",
  "mcp_server_name": "google-calendar-mcp",
  "default_config": {"defer_loading": true},
  "configs": {"search_events": {"enabled": false}}
}
```

| Tool | `enabled` | `defer_loading` |
| --- | --- | --- |
| `search_events` | `false`, from `configs` | `true`, from `default_config` |
| Any other tool | `true`, the system default | `true`, from `default_config` |